**Am I right that everyone joining a Zoom Video SDK session needs the identical session name? And what other session details should I have ready when asking for help?**

That's right. According to the Video SDK triage intake in the Zoom plugin for Claude, the `topic` / `sessionName` value must match exactly across everyone who joins the session.

The intake's session basics step asks you to copy and paste these details:

- `topic` / `sessionName`
- `userName`
- `password` / `sessionPasscode`, if the session uses one
- the SDK version, plus the UI Toolkit version if applicable

The UI Toolkit is the `@zoom/videosdk-zoom-ui-toolkit` package, one of the two UI approaches that the intake asks about; the other is a custom UI on direct SDK APIs.